**On-call runbook: lifting a responder's Claude Enterprise spend cap**

Use this runbook when an engineer working an incident needs more room under their spend cap. It relies on the Spend Limits API, which serves Claude Enterprise organizations only (not Claude Console organizations), and on the Python SDK's `client.beta` methods. The Enterprise Admin API key needs `read:spend_limits` for reads and `write:spend_limits` for writes.

**Before anything changes.** Confirm eligibility in the incident management system. One suitable rule demands a live incident ID with this engineer assigned to it.

**Step 1: capture the present cap.** Save this value, because the rollback depends on it. Both filters are lists, even for one member and one period.

```python
import anthropic

client = anthropic.Anthropic()

effective_limits = client.beta.organization.spend_limits.effective.list(
    user_ids=["user_01AbCdEfGh"], period=["monthly"]
)
```

**Step 2: write the higher cap.** Here `period` is a plain string. `amount` is also a string, counted in minor units such as cents.

```python
spend_limit = client.beta.organization.spend_limits.set(
    scope={"type": "user", "user_id": "user_01AbCdEfGh"},
    amount="500000",
    period="monthly",
)
print(spend_limit.id, spend_limit.amount)
```

**Step 3: widen access if needed.** Add the engineer to the incident-responders group for as long as the incident lasts. Skip this step when the existing access is enough.

**Step 4: reverse both changes.** Wait until the incident system marks the incident closed. An engineer who already had a per-user override (a cap written for that one member) gets the saved limit back. For an engineer who had none, remove the new override with `DELETE /v1/organizations/spend_limits/{spend_limit_id}`. Take the engineer out of the incident-responders group in the same pass.